An airline-lounge concierge app will launch in Osaka and Perth, and its developer wants one Claude model on Amazon Bedrock that accepts both the `jp` and `au` routing prefixes in its inference profile ID.

Anthropic's `bedrock-runtime` table lists `jp` for eight models: Claude Opus 5.5, Opus 4.8, Opus 4.7, Sonnet 5.5, Sonnet 4.6, Sonnet 4.5 (deprecated), Haiku 5.5 and Haiku 4.5. All eight take all five prefixes, so any of them fits. With Claude Haiku 5.5 the IDs are `jp.anthropic.claude-haiku-5-5` and `au.anthropic.claude-haiku-5-5`.

Three more models are listed with `au` but lack `jp`: Claude Opus 5, Opus 4.6 and Sonnet 5. They would meet only the `au` half of the plan. Since AWS adds prefixes during a model's life, its Anthropic model cards are worth checking before launch.